**Briefing: The Two Endpoints in the Logistics API Sample**

*Context.* Anthropic's Code Modernization Playbook says that modern integration architectures fold point-to-point links and file transfers into managed API gateways offering centralized security, monitoring and version management. To illustrate integration modernization, it presents a sample scenario: a logistics company moved its partner integration from FTP and Bash to a REST API platform in TypeScript with Claude Code, using prompts like "Convert this FTP-based file exchange protocol to a REST API design that supports real-time updates". The resulting class, `ShipmentAPIRouter`, defines two POST routes.

*Real-time creation, `/api/v2/shipments`.* A request passes through three middleware functions in order: authentication, validation against `ShipmentSchema`, and rate limiting. The handler creates the shipment and returns HTTP 201 with its `id`, the status `'CREATED'`, a `trackingUrl` and a `_links` object holding `self` and `events` paths. It then broadcasts a `SHIPMENT_CREATED` event on an event bus for real-time notifications. A try/catch block wraps all of the handler's work.

*Backward compatibility, `/api/v2/shipments/batch`.* This route also requires authentication, and it takes one uploaded file. The file may be in the legacy CSV format or in JSON. Records are created with `Promise.allSettled`, and the response is HTTP 207 carrying three counts: `total`, `successful` and `failed`.

*Which route fits.* A partner submitting one shipment as it arises matches the first route, whose reply identifies the new resource. A partner that still produces CSV files matches the second, whose reply summarizes how the batch went. Both routes call the same `createShipment` method with the partner taken from the request.